Running a separate pod for each Claude Managed Agents session on your own Kubernetes cluster takes something that watches the environment's work queue and hands out pods. Anthropic supplies that piece as a dispatcher, which polls the queue. It works on Amazon EKS, GKE (Google Kubernetes Engine) and other clusters, and it comes in the published Helm chart named `cma-sandboxes`. Managed Agents is in beta.